**Reviewing a teammate's MCP tunnel deployment. What privileges and restart or log settings do the reference containers run with?**

The reference Docker Compose file for MCP tunnels on Claude Platform (research preview) pins the `cloudflared` and `mcp-proxy` images by SHA-256 digest and gives both services these settings:

```yaml
restart: unless-stopped
user: "65532:65532"
read_only: true
security_opt:
  - no-new-privileges:true
cap_drop:
  - ALL
stop_grace_period: 30s
logging:
  options:
    max-size: "10m"
    max-file: "3"
```

In plain terms, each of the two containers runs as non-root UID and GID 65532 on a read-only filesystem, with all Linux capabilities dropped and privilege escalation disabled. They restart unless stopped, get 30 seconds to shut down, and rotate logs at `10m` with three files kept. It remains a reference approach, and you are responsible for adapting it to your organization's security requirements.